Server-to-Server (S2S) OAuth is a Zoom OAuth type intended for backend integrations, according to the scopes reference in the partner-built Zoom plugin for Claude, published in anthropics/knowledge-work-plugins. It uses admin-level scopes, meaning permissions whose names carry the `:admin` suffix, for example `meeting:read:admin`. An S2S app gets access to all users in the account, and it does so without user login or user consent.